Claude Enterprise exports leave out content that a user has deleted or that the organization's retention settings have removed. Admins planning a move to Claude Desktop on 3P (Claude Desktop on a third-party provider) should check the retention period before setting a timeline. One role needs special attention: Primary Owners don't see the personal "Export data" button, so the pilot should test how the Primary Owner's own history will move.